**Agent identity versus channel behavior in Claude Tag**

Claude Tag's agent identity is the set of accounts Claude acts with in Slack channels: the Claude app, the Claude GitHub App, and service accounts in other connected tools. It does not define how Claude behaves. Channel behavior comes from standing custom instructions, plugins, and channel memory, and those are configured separately from the identity.